Eight minutes into setup, an outside attorney gets an urgent client call and doesn't want to lose his answers. The cold-start interview of the privacy-legal plugin (anthropics/claude-for-legal) can be paused by saying "pause", "stop" or "let me come back to this".

The skill then has Claude write a partial configuration to `~/.claude/plugins/config/claude-for-legal/privacy-legal/CLAUDE.md` with this comment at the top:

```
<!-- SETUP PAUSED AT: [section name] — run /privacy-legal:cold-start-interview to resume -->
```

Unanswered fields get `[PENDING]` markers, which are distinct from `[PLACEHOLDER]`, the marker for a question the user chose to skip. When the attorney later runs `/privacy-legal:cold-start-interview` and the paused config is found, the skill tells Claude to welcome him back, name the section where he stopped, and offer to pick up there or start over. Questions already answered are not to be asked again.